**`applicationToken` for a Bedrock project under EFS**

`applicationToken` is the response field that a platform needs before it links an Amazon Bedrock project to an end customer's user profile for Enterprise Frontier Safeguards (EFS). The token must be a new one issued for that project, and it lasts about an hour. The AWS CLI command below returns it, with `anthropic-efs` as the program identifier and the project's ID in `PROJECT_ID`.

```bash
aws bedrock start-trusted-access-program-project-application \
  --program-identifier anthropic-efs \
  --project-identifier "$PROJECT_ID" \
  --region us-east-1
```